Because mid-conversation system messages change only the shape of a Claude Messages API request, they leave nothing stored server-side after the response. The developer appends a `role: "system"` entry to `messages`, and that entry flows through the standard inference path. This is what the label "request-shape capability" describes. The feature, offered on select Claude models, is eligible for zero data retention (ZDR), and restrictions apply to Covered Models.